`--max-idle` and `--max-concurrent-calls` are ignored by `ant beta:worker poll` whenever it runs with an `--on-work` script, which is a script called for each claimed work item. The first flag sets the wait on an idle session and the second limits simultaneous tool calls. In self-hosted Claude Managed Agents (beta), both must be passed to the `ant beta:worker run` command that the script starts.

```bash
# Poller
ant beta:worker poll --on-work ./start-session.sh

# Command started by start-session.sh
ant beta:worker run --max-idle 120s --max-concurrent-calls 2
```